"Should we split this service in two?" needs no file edits, only a recommendation, and an executor model is told to consult its advisor model before answering it. Judgment calls on design, architecture, or risk, answered without other tool calls, are treated as the place a second opinion pays most. Simple factual lookups and arithmetic are exempted explicitly in just one of the two prompts, the one for Opus executors. The instruction comes from the Opus checkpoint and Claude Haiku 4.5 coding prompts that Anthropic offers for the Claude API's advisor tool (beta).